Returning no resources at all is allowed for a Model Context Protocol (MCP) server, and so is offering a different set later on. Forbidden under version 2026-07-28 (MUST NOT) is letting the set depend on which connection a client uses or on other requests made over that connection; differences based on a request's authorization are permitted. These rules govern the reply to `resources/list`, which a server is required to give, listing what the requesting client can currently access, once it declares the `resources` capability.